# Questions new users ask about Claude Tag replies

**Do I need to type `@Claude` in a direct message?**
Not in a one-to-one DM. Everything you send there is addressed to Claude already, so Claude Tag always replies.

**Is a group DM the same?**
No. In a group DM that includes Claude, a top-level message without a mention gets a reply only sometimes. An untagged top-level channel message is similar: under the default **How Claude participates** setting, Claude answers some and leaves others alone.

**What is the indicator at the bottom of a thread?**
It is the working indicator, and it shows that a working session has started. A working session is what Claude runs in a thread for a request that needs investigation, tools, or a longer exchange. The indicator includes a **Stop** button.

**I mentioned Claude in a channel and see an emoji but no indicator. Was I missed?**
You were not. The reaction alone tells you that Claude picked up the message and is still deciding what to do or is answering directly in the thread.

**Can I change how often Claude replies without being asked?**
Yes, in three ways. Quiet one thread, switch unprompted replies off for an entire channel, or tell Claude which kinds of untagged messages it should answer.

**Where do I control Claude's scheduled work?**
Scheduled work is called a routine. A routine runs on a schedule and not in reply to a message, and it has its own controls, separate from the three above.